A platform engineer is filling in a request template in his team's HTTP tool. The template will look up details of files that Claude made in chats, and the tool asks which headers are mandatory and which may stay blank.

The call is `GET /v1/compliance/apps/chats/generated-files/{claude_gen_file_id}` in the Claude Compliance API, which returns metadata for a file the assistant created via tool use. It lists two headers, both strings: `anthropic-version`, and `x-api-key`, which is optional. A working request can carry the version header and send the compliance API key as a Bearer token, with no `x-api-key`:

```bash
curl https://api.anthropic.com/v1/compliance/apps/chats/generated-files/$CLAUDE_GEN_FILE_ID \
    -H 'anthropic-version: 2026-10-21' \
    -H "Authorization: Bearer $ANTHROPIC_COMPLIANCE_API_KEY"
```

He marks `anthropic-version` as always sent and `x-api-key` as optional.